**Loading outside skills through a settings file instead of a flag**

A developer who wants skills, commands and subagents from an outside folder can record that folder in a settings file instead of passing `--add-dir`. This needs Claude Code v2.1.349 or later and a folder that lies outside the other working directories. The project must also be in a Git repository where Git has never tracked `.claude/settings.local.json`, and otherwise `--add-dir` remains the required route. When the conditions hold, the folder goes under the `permissions.additionalDirectories` key in the project's `.claude/settings.local.json`.